**Using `{"role": "system"}` to add an instruction**

On Claude models that support mid-conversation system messages, an appended `{"role": "system"}` message can carry a new instruction as its text. The Claude Messages API then receives the instruction while the top-level system prompt stays as originally sent. Because nothing earlier in the prompt was edited, the prefix stored by prompt caching still matches and the cache remains valid. Placing the same instruction in the top-level system prompt would invalidate the system cache and the messages cache. This option is unavailable on Claude Sonnet 5.